One lookup from refusal category to handling logic can serve several parts of a Claude Platform application, since the category values match wherever they show up. A Managed Agents idle event reports the value in `stop_details.category`. On a `fallback` block, it sits in `trigger.category`. To check the values themselves, a developer opens the Claude API reference, goes to `messages` and reads the entry for `refusal_stop_details.category`.